**Q: What should my app actually do at each stage of a remote screen share in the Zoom Video SDK on Windows?**

The Zoom plugin's Windows Video SDK screen share guide (anthropics/knowledge-work-plugins) lays out a share status flow driven by the `onUserShareStatusChanged` callback. Each status calls for a different action:

1. **Start:** subscribe to the share canvas, the object through which the SDK renders the share into your window. The share is then active and visible.
2. **Pause:** optionally show a "paused" UI. In the guide's example code, the canvas subscription remains active during the pause.
3. **Resume:** re-subscribe if needed.
4. **Stop:** unsubscribe from the canvas, clear the share window, and remove the share from your tracking.

The example handles the window clearing on Stop with `InvalidateRect(mainShareWindow_, NULL, TRUE);`, after calling `unSubscribeWithView(mainShareWindow_)` on the canvas.